**Do I have to write my own shell and file tools for a self-hosted agent, or does the SDK ship some?**

The Anthropic TypeScript SDK ships them. `betaAgentToolset20260401(ctx)`, called with the session context `ctx`, returns the standard `agent_toolset_20260401` set: `bash`, `read`, `write`, `edit`, `glob` and `grep`. It lives in a separate, Node-only module:

```ts
import { betaAgentToolset20260401 } from '@anthropic-ai/sdk/tools/agent-toolset/node';
```

The tools come back as `BetaRunnableTool` objects, the same shape that `client.beta.messages.toolRunner` accepts, and you can hand them to the self-hosted worker for managed-agents sessions.

Be careful where you run it. The toolset executes shell and file operations directly on the host, so run it inside a container or another isolation boundary that you control.